A batch review in Claude Tag applies one policy to every document in a folder. Your Slack message names the folder and the policy, both of which Claude reads from the channel's connected tool:

```text
@Claude go through each document in the vendor-docs folder and check it against the data-handling policy. Post a table with one row per document: what it covers, what's missing, and anything unclear.
```

Specifying one row per document bounds the work, and the review returns in a shape you can check.